**Should my UI show "connection lost" when a Claude stream with tools goes quiet?** *Chat replies flow steadily, but our document-writing tool produces long gaps that scare users.*

A quiet stretch alone doesn't show that the connection dropped. By default, the Messages API buffers each key and value of a tool's `input` until it is complete, so there might be delays between events while the model generates a value. When the key and value are complete, the API emits them as multiple `content_block_delta` events carrying chunked partial JSON.

A "working" indicator suits an open `tool_use` block better than a failure message does. Tool use also supports fine-grained streaming for parameter values, which you enable on individual tools with `eager_input_streaming`.